# What a Security posture comparison job has to remember between runs

The daily comparison of stored Activity Feed attestation activities with Claude Compliance API Security posture results depends on earlier runs. These records need storage.

**First run, per organization.** Each run begins after the day's re-read of the feed completes, so late activities are stored. It takes each `uuid` from List organizations and calls the endpoint once per organization. Save the `evaluated_at` of an organization's first 200; that value is its first run.

**Read or not read, per run.** A 404 (the answer on every run for an organization the endpoint does not serve) or calls that fail after pacing, 429 handling, and retries mean not read. That is never a change.

**Pending Look into verdicts.** Most are acted on only when the next run that reads the organization shows them again, and unread runs neither count nor restart that wait. One is flagged for review immediately: an `attested`, `changed`, or `renewed` activity with `completed`, created after the first run, whose first comparison finds `attestation` `null` and `status` `failed` with a `current_value`. The Security posture page may then display a failing check as Passed. Detecting this requires knowing whether the activity was compared before.

**States already acted on.** When `attested_at` equals the newest such activity's `created_at` but `state` is `review_due`, `check_passing`, or `setting_changed`, the attestation is not in effect. The verdict is Expected: act once per new state with no wait for an activity, and clear the record when `in_force` returns.

**Unknown actions seen.** Activities whose `action` is outside `attested`, `changed`, `renewed`, `cleared`, and `lapsed` are left out, and each new value is flagged once.

Entries with `status` `descriptive`, `not_applicable`, or `not_evaluated` are skipped, and a `not_evaluated` run does not count for that control. A control missing from the response is reported as not in the response, never as `passed`.